**What to have ready before streaming Zoom events**

An Account ID, a Client ID and a Client Secret come from a Server-to-Server OAuth app created in the Zoom Marketplace. Together with a WebSocket subscription that has events enabled, they make up the prerequisites for Zoom WebSockets. Anyone needing help with Server-to-Server OAuth is sent to the zoom-oauth skill for full authentication flows, and anyone troubleshooting should try the 5-Minute Runbook (`RUNBOOK.md`) before debugging deeply. These pointers come from `setup-zoom-websockets`, a skill in the Zoom plugin for Claude.